**I can't find anything named "breakout" in the Zoom Windows Meeting SDK getters. Where is it, and what about webinars, Q&A, polls, whiteboard and streaming?**

Breakout rooms are abbreviated to BO: you call `GetMeetingBOController()` on the meeting service and receive an `IMeetingBOController`. The Zoom plugin's architecture guide, found in Anthropic's knowledge-work-plugins repository, gives the others as webinar features, Q&A management, polls and surveys, whiteboard and live streaming, each with a getter on `IMeetingService`:

```cpp
IMeetingBOController* boCtrl = meetingService->GetMeetingBOController();
IMeetingWebinarController* webinarCtrl = meetingService->GetMeetingWebinarController();
IMeetingQAController* qaCtrl = meetingService->GetMeetingQAController();
IMeetingPollingController* pollingCtrl = meetingService->GetMeetingPollingController();
IMeetingWhiteboardController* whiteboardCtrl = meetingService->GetMeetingWhiteboardController();
IMeetingLiveStreamController* liveStreamCtrl = meetingService->GetMeetingLiveStreamController();
```